**Could an `anthropic_access` event just be an automated scan? And how would I confirm the event is genuine?**

It isn't a scan. Anthropic's automated safety monitoring produces no such event. When the Compliance API Activity Feed contains an `anthropic_access` event, a person at Anthropic viewed your data, and Access Transparency on Claude Platform recorded it.

To learn why, look up the event's reason in the reason codes, which describe the types of reasons Anthropic would access content. To check the events themselves, use the transparency log, which is how Access Transparency events are verified.